Expect to archive the same agent twice if you archived it after a backup and then restored that backup in self-hosted Claude Managed Agents. The same holds for other later changes, since agents, environments, vault credentials, and sessions all revert to the state captured in the backup. With the server running and the sandboxes still stopped, point your client at the server and apply each change again. This stage of the restore is called "Redo later changes."